**My understanding is that Brand Voice doesn't just dump unresolved questions on me, it suggests an answer for each one. Correct?**

Yes. According to the discover-brand skill in Tribe AI's Brand Voice plugin for Claude Cowork, every open question includes an agent recommendation. Open questions are the ambiguities the discovery agent could not resolve while searching for brand materials, such as a 2023 style guide that conflicts with a 2024 brand update. The skill tells Claude to present these questions as "confirm or override" and not as dead ends. In practice, the user sees the agent's recommendation for each question and either accepts it or replaces it with a different decision.